**Consistent uptime, latency, and throughput, as reported for OpenRouter**

Consistent performance on uptime, latency, and throughput was one result reported from OpenRouter's use of Claude through AWS. Another was that the company could manage access with the AWS IAM (identity and access management) credentials it already used for other AWS services, while it and its users reached the newest features of the native Claude API directly. These claims came from AI Platform Engineer Tomas Oliva, speaking about Claude Platform on AWS.